**`between_tools` and `diagnostics` in Anthropic PHP SDK 0.52.0**

`between_tools` is a thinking type that the Anthropic PHP SDK added in version 0.52.0, released on 2026-09-28. In that version, cache diagnostics also became generally available (GA). The feature is exposed under the name `diagnostics` in two places: on `Message`, and on `MessageCreateParams`, the parameters for creating a message.